`last_sync_ended_at` on a `plugin_marketplace` object in the Claude Enterprise Plugins API is the time when the most recent synchronization attempt finished, whatever its outcome. For a connected repository that has not synchronized yet, it holds the time when the marketplace was created. For a marketplace that is not synchronized, it is `null`. An example value is `"2026-09-10T22:15:03Z"`.